`managed-agents-2026-04-01` is the beta header for Claude Managed Agents. It covers the product as a whole, including the features for reviewing and monitoring agent sessions, such as session webhooks and event listing. Managed Agents has beta status on each platform that offers it: the Claude API, Amazon Bedrock, Claude Platform on AWS, and Claude Models on Google Cloud (Anthropic managed).